A ski-rental shop's API stuffs every problem into one string, such as "size missing; date in the past", and the mobile client splits it on semicolons. The developer wants Claude to list each problem separately, and wants the list to be optional for replies with nothing to report.

Structured outputs on Claude Platform make Claude's answer follow a JSON schema, so the error list is modeled in the schema. In Python, one Pydantic class describes a single error, and the top-level class holds a list of them:

```python
from pydantic import BaseModel


class APIError(BaseModel):
    code: str
    detail: str


class APIResponse(BaseModel):
    status: str
    errors: list[APIError] | None = None
```

Each `APIError` pairs a `code` string with a `detail` string. The `| None = None` part makes `errors` optional, with `None` as its default. The call to `client.messages.parse` takes `output_format=APIResponse` and a supported model such as `claude-opus-5-6`.